**Odd one: I interrupted a Claude Managed Agents session, left it alone, and later found a workflow run had ended with `timeout_error`. It wasn't even doing anything. Bug?**

That is expected behavior. A workflow run in Claude Managed Agents (beta) is the background execution of a program the agent wrote to run other agents, and each run has a lifetime. Pausing doesn't freeze that lifetime. If your `user.interrupt` left the run paused, time kept counting against it, and the run can end with `timeout_error` while still paused. The ending is reported: a run that finishes after an interrupt still sends `workflow_run.status_ended`. When you want the work completed, send a `user.message` asking the agent to continue its runs before the lifetime passes, because the runs might be waiting for that message.